Before recommending any training to her nonprofit's program managers, Olena likes to know who made it. With a course about people and AI agents working together, her question is pointed: did people write this, did AI write it, or was the work shared in some way?

For the Claude Academy course "Building Effective Human Agent Teams (Beta)", the work was shared along a clear line. The course was created by a human-agent team. Humans wrote and researched all of the content, while agents helped with refining animations and exercise ideas. Olena can pass that division of labor along when she recommends the beta course, which teaches team leads and innovators how to prepare for the move from single-player AI, used as a task assistant, to multiplayer AI, built as a human-agent team.